`endpoint_url` and `headers_wo_version` on the Anthropic Terraform provider's `anthropic_beta_telemetry_destination` resource are linked. When the scheme, host or port of `endpoint_url` changes, `headers_wo_version` should change in the same apply. The alternative is to replace the resource:

```
terraform apply -replace
```

If neither is done, the API removes all request headers from the OpenTelemetry destination and `header_names` reads back empty. The provider does not send the headers again until `headers_wo_version` changes.